A sandboxed iframe that scrolls is what a reviewer sees for a generated web page in the full hill-climbing eval viewer of the claude-api skill, and the attachment kind behind it is `html`. The browser's own PDF viewer corresponds to `pdf`. Preformatted text in a `<pre>` element comes from `json` or `text`, while pictures drawn inline come from `image` or `svg`. All of these can be collapsed and reopened with Hide/Show. A download chip in place of a preview means the artifact is something else, such as a pptx or docx, attached with the kind `file`.